# Decision guide: filter or group skill usage results

The Claude API endpoint `GET /v1/organizations/analytics/skills` reports per-skill usage for organizations on a Claude Enterprise plan and needs an API key with the `read:analytics` scope. Two query parameters shape its results: `filter[]` scopes them, and `group_by[]` breaks them out by a dimension.

| Question | Parameter |
|---|---|
| Which skills are used in Cowork? | `filter[]=product:cowork` |
| How does usage split across products? | `group_by[]=product` |
| What did one member use? | `filter[]=user_id:{id}` |
| What did each member use? | `group_by[]=user_id` |
| What did one RBAC group use? | `filter[]=rbac_group_id:{id}` |
| How do groups compare? | `group_by[]=rbac_group_id` |
| How are private skills used? | `filter[]=share_status:private` |

**Filter when the value is known.** A `product` value is `chat_cowork_unified`, `chat`, `claude_code`, `cowork` or `office_agent`, and the first works only where Chat and Cowork unified is available. A `user_id` is a tagged id (`user_...`) as seen in responses. An `rbac_group_id` is either the tagged `rbac_group_...` id, also emitted by the spend-limits API, or a bare group UUID, and it selects users who held that group at any point during each covered UTC day.

**Two dimensions are filter-only.** `share_status` (`organization`, `private` or `public`) and `skill_name` (matched case-insensitively) cannot be grouped on.

**Group when comparing.** `group_by[]` accepts `product`, `rbac_group_id` and `user_id`, up to 100 entries, and returns 400 for anything else. Each grouped row includes the dimension values as extra fields, and pagination through `next_page` works the same way.

**Group rows overlap.** A user appears under every RBAC group they held at any point during each covered UTC day. Adding those rows can therefore exceed the organization-level total.